Can a credential that isn't tied to a workspace be aimed at one from the provider block? For the beta `anthropics/anthropic` Terraform provider on the Claude API, the answer is usually no. A block using an `org:admin` profile or an Admin API key may not name a workspace. The answer is yes only for an API key that has no workspace scope and is not an Admin API key, on provider 0.2.0 or later. Such a key operates in the workspace given by the `workspace_id` argument.